**First time doing this, sorry if it's basic. Our software provider registers our EFS bucket. What do they need from me before I run CloudFormation?**

Three details: your AWS account's ID, the bucket's name and the AWS region. Send those to the provider before deploying the Enterprise Frontier Safeguards (EFS) storage stack. When you deploy, set the `BucketName` parameter to exactly the name you gave them.

After the stack is up, tell the provider that you have deployed. They press "Test setup"; you don't. The same goes for questions: wherever the template file refers to the Claude Console or sends you to Anthropic, go to the company that registers the bucket for you.